Finding out who is placing the biggest bets on Polymarket and Kalshi involves three things: the large trades themselves, the wallets behind them, and some reading of the overall flow. Claude gains access to all three through Polywhaler, a Claude marketplace plugin that follows large prediction market trades, called whale trades. The lookups become available once the plugin is connected, and the analysis of the flow is Polywhaler's.